**Getting a console and network panel for an MCP App on iOS**

Debugging an MCP App on iOS calls for the same views a developer uses on desktop: a console, a network panel and an element inspector. All three are available from a Mac connected to the device. The Claude iOS app displays an MCP App, the app tied to a Model Context Protocol (MCP) tool call, within a `WKWebView`. Set up the connection by following Apple's guide to inspecting iOS, then look under the device's name in Safari's **Develop** menu for the Claude web view. The tool used to inspect it is Safari's Web Inspector.